**Q: My key lists Claude Enterprise members without trouble, but signing one out gives 403. Doesn't that mean the key expired or got deleted?**

No, a deleted key would produce 401. On the beta Admin API endpoint `POST /v1/organizations/users/{user_id}/sign_out`, 403 has one meaning: the key doesn't carry the `write:members` scope. Listing members needs only `read:members`, which explains why that call works.

You'd see 401 when the key is absent from the request, invalid, or deleted. There is one less obvious 401 case as well: a key created for a parent organization that isn't bound to a single organization. For your 403, use an Enterprise Admin API key with `write:members` that was created in the member's organization.